After a resource is deleted from a Managed Agents session, the Claude API sends back a small confirmation made of three fields. One field, `type`, labels the result. Another, `session_resource_id`, names the resource that was removed. The third, `id`, repeats that ID and is deprecated. This confirmation comes from the beta Delete Session Resource endpoint, and its object type is `BetaManagedAgentsDeleteSessionResource`.